"Why can't I send the configuration along with each run?" asks a developer building a code-migration tool. She currently keeps dated copies of her prompt in a folder so she can tell which job used which wording.

Versioning is the reason Claude Managed Agents (beta) keeps agents and sessions as separate objects. An agent is a persisted, versioned configuration of model, system prompt, tools, MCP servers and skills. Every update that changes it creates a new version, and each version is immutable. A session, one run that references the agent, pins to a version at creation time.

For the migration tool, she creates the agent once with `POST /v1/agents` and edits it with `POST /v1/agents/{id}`. Each migration starts through `POST /v1/sessions` and is tied to whichever version it pinned when created, and later edits cannot alter that version.